A designer for a conference-planning tool delivered three badge colors, for waiting, approved, and refused, and asked the developer to apply them to the customer row and to each item beneath it.

Those three colors suit only the top row. For Enterprise Frontier Safeguards (EFS) on Claude Platform, a customer's user profile holds `programs.efs`, which has two levels of status. The overall `status` is `pending`, `active`, or `rejected`. Each entry under `features` has its own `status`, limited to `active` or `inactive`:

```json
{
  "status": "active",
  "features": {
    "data_retention_exemption": { "status": "active" },
    "cmek": { "status": "active" },
    "storage": { "status": "active" },
    "human_review_exemption": { "status": "active" }
  }
}
```

The feature rows therefore need a separate two-state badge. The API reference describes the object as `user_profile_efs_program` on `user_profiles`.